The self-hosted environments setting for Claude Code is off by default for an organization that has not set it. In the Claude Compliance API, that unset starting state shows up as a `previous_value` that is either null or missing altogether, and both cases mean the default of off was in effect. The record comes from `GET /v1/compliance/activities`: a `ClaudeOrganizationSettingsUpdated` activity whose `updates` include the type `claude_code_self_hosted_environments_enabled`.